A chat window that waits for Claude's first status line before showing any activity can stay empty through a whole thinking block, because a block may contain no status lines. Displaying the app's own indicator, such as a spinner, until one arrives covers that case. Other blocks produce several lines. This variation is normal for thinking titles, the beta feature of streamed Claude Messages API requests that use `display: "titles"` with the `thinking-display-titles-2026-12-01` beta.